Before removing an old payment function, a backend developer needs to know which files still call it. She has been pasting files into prompts one by one and asking about each.

An agent built on the Claude Agent SDK for Python can search with the `Grep` tool instead. Its only required input is `pattern`, a regular expression. Optional inputs shape the search:

- `path`: the file or directory to search
- `glob`: a glob pattern that filters files
- `type`: a file type to search
- `output_mode`: `"content"`, `"files_with_matches"` or `"count"`
- `multiline`: a boolean that enables multiline mode

Since she wants a list of files rather than lines, a suitable input is:

```python
{
    "pattern": "charge_legacy\\(",
    "path": "/repo/services",
    "glob": "*.py",
    "output_mode": "files_with_matches",
}
```